After a merger, a systems integrator must compare how two Claude organizations are set up. His draft table has blank cells for who manages the encryption key, whether activity is being recorded, and one data use option.

The Compliance API fills them through `GET /v1/compliance/organizations/{organization_id}/settings`, provided that each organization belongs to his API key's hierarchy. Others return 404.

`cmek_enabled`, the admin setting "Encryption keys", reports whether the organization uses a customer-managed encryption key (CMEK). It is reported for Claude Enterprise organizations and shows the arrangement at the organization level. `compliance_api_logging_enabled`, the admin setting "Compliance API", reports whether the organization's activities are recorded for the Compliance API, and it is omitted on plans without the Compliance API. `frontier_data_use_enabled` reports whether the frontier services data use setting is on. His script has to tolerate absent entries.